**Exponentiation in the sample `calculator` tool**

The `calculator` tool evaluated in the Claude Cookbook "Tool evaluation" notebook (Python, September 10, 2025, model set to `claude-sonnet-4-6`) rejected the caret `^` for powers. The agent had to switch to `**`, as in this working expression:

```
10000 * (1 + 0.05/12)**(12*3)
```

In its feedback the agent recommended documenting the supported operators (`**`, `/`, `*`, `+`, `-`) and adding syntax examples to the tool description, saying such changes would reduce trial and error.